Even at the maximum `limit` of 1,000 (the default is 20), one Admin API response may not hold all the members or invites of a Claude Enterprise organization. While `has_more` is not yet `false`, request another page, using the `first_id` and `last_id` fields of the previous response as markers. At most one of the parameters `before_id` and `after_id` may be sent per request. This method, used by member and invite lists, is called ID-based pagination.